**Finding help and configuration from a Claude Code session**

Someone who wants to edit keyboard shortcuts in Claude Code can open the shortcuts file with `/keybindings`. To check the status of an IDE integration, or to manage it, the command is `/ide`. Viewing how hooks are configured is the job of `/hooks`. For general assistance along with a list of the commands that are available, run `/help`.